**Writing error handling for creating federation rules via the Claude API. Where in the response do I read the specific code?**

Read `error.details.error_code` in the response body. For `POST /v1/organizations/federation_rules` (Create Federation Rule), an endpoint-specific code such as `sandbox_egress_restricted`, which is sent with HTTP 403, appears as the value of that field. Don't write your handler as though that code were the only possible failure, though. Like every Claude API method, this one can also return the general HTTP errors. It also rejects invalid issuer or service account references with a 400 and a duplicate rule name with a 409, so check the HTTP status as well as the nested code.